**Choosing scopes for a Compliance Access Key that reads the directory**

The Compliance API's directory endpoints for Claude Enterprise split across two scopes, `read:compliance_org_data` and `read:compliance_user_data`. The job at hand determines which ones the Compliance Access Key needs.

**Cataloging roles.** Select `read:compliance_org_data`. It covers List Compliance Roles (`GET /v1/compliance/organizations/{org_uuid}/roles`), a paginated list of the roles defined on one organization, and Get Compliance Role, which fetches a single role by ID. Role records include `id` (such as `rbac_role_01N2pQrS8tUvWxYz5AbCdEfGh`), `name`, `description`, `created_at` and `updated_at`.

**Cataloging groups without their people.** The same org-data scope is enough. `GET /v1/compliance/groups` lists role-based access control (RBAC) groups and groups provisioned through SCIM (System for Cross-domain Identity Management). Get Compliance Group retrieves one by ID.

**Seeing who belongs to a group.** `GET /v1/compliance/groups/{group_id}/members` requires `read:compliance_user_data`. A job that lists groups and then opens each membership crosses both scopes, so create its key with both.

**Reading members' saved instructions.** The beta `user_preferences` endpoint, limited to Claude Enterprise organizations, needs `read:compliance_user_data`. Holding only `read:compliance_org_data` results in 403 Forbidden.

| Task | Scope |
| --- | --- |
| List or get roles | `read:compliance_org_data` |
| List or get groups | `read:compliance_org_data` |
| List group members | `read:compliance_user_data` |
| List user preferences | `read:compliance_user_data` |

The role list, group list and group member list all take the `limit` and `page` parameters used by the organization users endpoint, with `next_page` passed back unchanged as `page`.